**Developer key or provider credential: tracing a `401`**

Two credentials are in play when Claude Code runs through an LLM gateway: the developer key sent to the gateway, and the provider credential the gateway forwards with. The author of a `401` in the gateway log tells which is at fault. One written by the gateway implicates the developer key or its header; one originating at `api.anthropic.com` or the provider's endpoint implicates the provider credential. On the developer's side, this situation surfaces as `Invalid API key`, `Not logged in`, or `Please run /login · API Error: 401`.